Growthbook is a plugin in the Claude marketplace, described in its listing as an "MCP Server for interacting with GrowthBook - an open source feature flagging and experimentation platform." Its maker is Ryan Feigenbaum. The plugin carries the Verified developer tier, a label given to plugins that come from developers whose identity Anthropic has verified.